**Prefill support on newer Claude models**

Prefill on the last assistant turn, where the request itself supplies the start of Claude's reply, is no longer supported starting with Claude 4.6 models and Claude Mythos Preview. Any prompt that depended on the technique with an earlier Claude generation has to be reworked to use an alternative when it moves to those models or newer ones. During a migration, check each Claude API request builder for conversations that end with developer-written assistant text.